The OpenShell Policy Advisor workflow (NVIDIA OpenShell v0.1.2) begins with three information-gathering steps after a `policy_denied`. First the agent reads the denial response body, using `layer`, `method`, `path`, `host`, `port`, `binary`, `rule_missing` and `detail` as evidence. Second it fetches the current policy, and third, if the response body is incomplete, it fetches recent denials:

```
GET /v1/policy/current
GET /v1/denials?last=10
```